**`RefreshOnHoldError` compared with `httpx2.HTTPStatusError`**

`RefreshOnHoldError` signals that a customer's refresh token must not be sent again, since a resend can end the customer's link. Don't catch it in order to try again. It is defined in Anthropic's Python refresh sample for Linked billing, which uses the beta Claude Platform OAuth service. The sample raises a different exception, `httpx2.HTTPStatusError`, when `auth.claude.com` refuses the request in a way that keeps the refresh token usable.

```python
class RefreshOnHoldError(Exception):
    """The refresh token must not be sent again. Don't catch this to try again.

    If new_tokens is set, only the write failed: store those tokens.
    """

    new_tokens: ConnectionTokens | None = None
```